**How an intercepted authorization code can lead to full account access**

Full account access is what an attacker can reach from a single intercepted Zoom authorization code when the flow lacks extra protection. Holding the code, the attacker redeems it with the `client_secret` and is handed both the `access_token` and the `refresh_token`. This chain of events is how the Zoom plugin's guide in Anthropic's knowledge-work-plugins repository explains the risk of running OAuth without PKCE, short for Proof Key for Code Exchange, an OAuth 2.0 extension meant to prevent code interception attacks.